Code that parses a Claude Enterprise organization's list of plugin marketplaces from the Claude API has two things to read at the top level of the JSON: the marketplaces themselves and a marker for continuing. The marketplaces arrive as an array of objects under `data`. The marker is `next_page`, whose value is a token string or null. This two-field object, delivered with status 200, is the success response of the List Plugin Marketplaces endpoint. Neither Claude Platform (Claude Console) organizations nor organizations with HIPAA readiness enabled can call the Plugins API.